### `Write` tool input in the Python Agent SDK

`Write` is the name of the Python Agent SDK (`claude-agent-sdk`) tool that puts content into a file. Its input is a dict with exactly two keys, and both are strings. `file_path` identifies the file to write and is an absolute path. `content` carries the text that goes into that file. Neither key is typed as optional.

```python
{
    "file_path": str,  # The absolute path to the file to write
    "content": str,  # The content to write to the file
}
```